**`inference_geo` versus the location setting**

`inference_geo` is the per-request field that handles US-only inference on Claude Models on Google Cloud (Anthropic managed): set `inference_geo: "us"` on each request. It is easy to confuse with the client's location setting, read from `ANTHROPIC_GOOGLE_CLOUD_LOCATION`. That setting defaults to `global`, should stay at `global`, and is separate from where inference runs.